**Q: "One approval handler covers everything" was my understanding. True for the simple Python streaming loop in Claude Managed Agents?**

Not as written. The loop's `ask` branch sits inside the case for custom tools, the ones your own client executes:

```python
case "agent.custom_tool_use":
    match event.evaluated_permission:
        case "ask":
            ...
```

Only custom tool calls reach it. Built-in tools and MCP tools, whose events are `agent.tool_use` and `agent.mcp_tool_use`, need their own `ask` branch added to the loop. This matters when an agent uses the `auto` permission policy, under which a call can pause for your approval. When nobody is watching the run, answer `deny`, and never answer `allow` to every paused call.